The Nevis MCP connector links Claude to Nevis, which calls itself "the AI platform for wealth management." After it has been connected, a user can ask Claude to look up their clients, review and update their tasks, and capture notes, all without leaving the conversation. One condition applies: the user needs an active Nevis account.